**For a change to Anthropic's Computer Use Demo, I just commit to the main repository directly, right?**

No, contributions go through a fork and a pull request. The contributing guidelines for the Computer Use Demo in anthropics/claude-quickstarts describe a development process with three steps. You begin by forking the repository and creating a branch for your changes. Next you make those changes while following the project's coding standards, which include PEP 8 style and type hints on all Python functions. The last step is to submit a pull request that contains a clear description of the changes.